**Q: So Headstart wants to grow without its output depending on how many people it hires. Is that a fair reading?**

Yes. Anthropic's case study on Headstart, a software development company that uses Claude for most of its coding tasks, says its goal is to remain "AI-native" as it grows. In practice that means using tools like Claude to maintain exponential productivity gains instead of scaling linearly with headcount, where output would rise only in step with the number of employees. The case study presents this as a goal, and adds that Headstart sees each update as an opportunity to revolutionize software development.